# Troubleshooting: List Service Account Workspace Members (Claude API)

These entries cover `GET /v1/organizations/workspaces/{workspace_id}/service_accounts`, the Claude API call that lists the service accounts that are members of a workspace.

**The request is refused although the key works for other administration tasks.**
Check what kind of credential is in the `Authorization` header. Admin API keys are not accepted by this endpoint. It needs an OAuth access token scoped to `org:admin`, which comes either from `ant auth login --scope org:admin` or from a workload identity federation rule.

**The response is a 400.**
Find out whether the workspace has been archived, because archived workspaces return 400 from this endpoint. To audit memberships of an archived workspace, approach from the service account's side and call `GET /service_accounts/{id}/workspaces`.

**A service account that used to appear is now missing.**
See whether that service account was archived. Memberships belonging to archived service accounts are left out of the results. Note how the two archive cases differ: an archived workspace makes the request fail with 400, while an archived service account is simply omitted from a list that otherwise succeeds.

**The default-workspace membership does not show up.**
That is expected behavior. The list excludes the implicit default-workspace membership.

**Only some of the members come back.**
Look at `next_page` in the response. A non-null value is a cursor, and sending it as the `page` query parameter returns the next batch.